A language-learning app sends the same 700-token set of grading instructions with every student sentence. On Claude Sonnet 5 those instructions were too short to be cached, and the developer was considering padding them with extra examples just to qualify.

Prompt caching has a minimum prompt length, called the minimum cacheable prompt, and it is lower on Claude Opus 5.6. The minimum is 512 tokens, down from 1,024 on Claude Sonnet 5. A 700-token prompt sits below the old threshold and above the new one, so the padding is unnecessary once the app runs on `claude-opus-5-6`. Shorter prompts can be cached with no code change.

The minimum also drops to 512 tokens for applications that move to Claude Opus 5.6 from Claude Opus 4.8, 4.7, 4.6, 4.5 or 4.1.